`connector_request_approved` is an HTTP 400 error in the Claude platform's beta Connector Requests API. It means the Connector Request is already approved and no member is waiting on it, so it cannot be denied. If members should not be able to ask for the directory connector again, set a Connector Request Block. The error's `details` have the type `BetaConnectorRequestApprovedErrorDetails`, which carries this field:

```
error_code: "connector_request_approved"
```